`time_to_request_ms` is an optional number on `SDKResultMessage`, the final result message in the TypeScript Agent SDK. It gives the time in milliseconds from the start of the turn until Claude Code sends the API request. The field is present on the success arm (`subtype: "success"`) only, and it requires Claude Code v2.1.162 or later.

```typescript
time_to_request_ms?: number;
```